**Q: How do I prove that Keycloak roles really restrict which tools an agent can use in self-hosted Claude Managed Agents?**

Run the role removal test, which applies when Keycloak accepts your deployment's workload authorization grants. Start with a test agent whose Keycloak user has the role of every scope. Pick one role, remove only that role from the user, and have the agent call a tool that needs it. The session's deployment log must contain `did not accept`. Restore the role, confirm that the same call works, and move to the next role until all are covered.

An agent lacking a role still receives a token, and only the MCP server's audience and scope checks stop it. Rerun this test whenever roles change.